Tokens are the small chunks of text that Claude counts as it reads a member's input and writes its response. On Claude Enterprise they are the unit in which an organization's pooled consumption is measured. Since both the reading and the writing are counted, the amount of text involved matters for spend: longer prompts tend to cost more, and so do longer conversations.